A sales operations manager at a software reseller has three wishes for the team's customer relationship management (CRM) tool. Reps should have a phone panel beside each record, dial from the contact list with one click, and record each call's outcome with notes.

All three appear among the high-level scenarios in `build-zoom-phone-integration`, the Zoom Phone reference skill of the partner-built Zoom plugin in Anthropic's knowledge-work-plugins repository. The phone panel matches the CRM softphone pane, which uses Smart Embed (an iframe plus postMessage) with contact search/match callbacks. One-click dialing matches click-to-call from an account or contact table via `zp-make-call`. Recording the outcome matches the call disposition workflow, which uses `zp-save-log-event` and a custom notes page. Her developer can find the details in the skill's `scenarios/high-level-scenarios.md` file.